Workload identity federation (WIF) for an Anthropic organization is administered through issuers and rules in the Claude Admin API, and both can be created, listed and archived with an `org:admin` OAuth token (API keys are rejected). For issuers, use `ant beta:organization:federation:issuers create|list|archive`, `client.beta.organization.federation.issuers` in Python, or `/v1/organizations/federation_issuers`. For rules, use `ant beta:organization:federation:rules create|list|archive`, `client.beta.organization.federation.rules` in Python, or `/v1/organizations/federation_rules`.